**I got an `AnthropicInvalidDataException` when reading a property, well after `Messages.Create` had returned fine. Shouldn't a malformed response blow up at the call itself?**

Not with the default settings. In rare cases the Claude API might return a response that doesn't match the expected type, and the Anthropic C# SDK does not throw when that response arrives. It throws `AnthropicInvalidDataException` only if you directly access the property concerned. That explains the timing you saw: the call succeeded, and the exception came from the line that read the mismatched property.

To find the problem earlier, check the whole response upfront by calling `Validate()` on it, or set the `ResponseValidation` option to `true`.